**A prompt to connect a Claude account after a Slack DM limit**

A Slack member who has been messaging Claude one-to-one without a Claude account may send a DM and receive a request to connect an account instead of an answer. One cause is that the member has reached a time, spend, or session limit on organization-billed DMs. Once they connect, billing moves to their own seat and the DMs use their own account. A task in progress can run beyond the limit before this happens, since Claude Tag evaluates these per-member limits only as each new message comes in.